The web reference map is a file in the virtual-agent skill of the Zoom plugin for Claude, a partner-built plugin in Anthropic's knowledge-work-plugins GitHub repository. Under its "Core Docs" heading it lists four Zoom Virtual Agent web documentation pages:

- Get started: https://developers.zoom.us/docs/virtual-agent/web/get-started/
- Chat embed: https://developers.zoom.us/docs/virtual-agent/web/chat/
- Campaign controls: https://developers.zoom.us/docs/virtual-agent/web/campaigns/
- SDK reference: https://developers.zoom.us/docs/virtual-agent/web/reference/

All four addresses sit under the common path developers.zoom.us/docs/virtual-agent/web/.